**Decision guide: where a tax request goes in Anthropic's Small Business plugin**

The tax-season-organizer skill in Anthropic's Small Business plugin prepares material for an accountant. Three questions determine how a tax request is handled.

**1. Has the owner said that the period's books are closed?**
- If not, the request routes to `/tax-prep`, which confirms that the books are closed and reconciled and only then runs tax-season-organizer.
- If so, the skill can be used directly. Phrases such as "run the quarterly estimate off the closed numbers" or "just the contractor W-9 list" qualify.

**2. Which country is the business in?**
Both of the skill's paths are US federal tax: self-employment tax, the federal bracket table, 1099-NEC and W-9. Step 0 of the skill therefore has Claude read `Country` from the `## Business context` block before it chooses a mode.
- If the value is absent, Claude is to ask.
- If it is the US, Claude continues to the third question.
- If it is anything else, Claude is to say in one line that the paths are built for US federal tax, stop the US math, and offer `/close-month` for the periods in scope, which gives the accountant a closed-books packet. Running a US calculation anyway, or relabeling one as a generic estimate, is forbidden.

**3. Which mode do the owner's words point to?**
- Estimated payment, quarterly taxes, how much to set aside, safe harbor, or Q1 through Q4 indicate the quarterly estimate.
- 1099, 1099-NEC, year-end, contractors or W-9 indicate year-end 1099 prep.
- When the intent is ambiguous, Claude is to ask: "Are you looking at your estimated tax payment for this quarter, or are you preparing 1099s for your contractors — or both?"